In a tabletop role-playing companion app, the developer wrote a switch that sends small talk to one Claude model and complicated rules disputes to another, all within the same campaign chat. That design works against latency on the Claude API. Switching models inside one conversation starts the prompt cache over, so the stored prefix of the chat no longer helps, and for many pairs of models it also drops the earlier model's thinking. The model should be chosen once per conversation. Different kinds of traffic can still run different models: the app's character-name generator and its campaign chats need not share one. Within a campaign chat, the better control is effort, the setting for how many tokens the model spends. Its per-message form can be raised for a rules dispute while keeping the cached prefix.